The head of a small analytics group has a queue of one-off number requests from every department and no time to clear it. At Cyera, VP of AI Steve Klementowski said Claude shifted that work outward: everyone in the company is now doing self-service analytics, meaning employees run their own data analysis. He described a pent-up need for this ability, saying, "People are going wild doing their own data analytics." According to Klementowski, the change has helped scale Cyera's analytics team, whose members focus less on doing the analytics themselves and more on how to provide people with the data and the context around it.